**Giving the retail analysis code and its own model**

A data analyst exploring the retail example in Anthropic's anthropics/commerce-agents repository wants its analysis step to be able to run code. He would also like to try a model for that step other than the main one.

Two environment variables configure the retail analysis delegate, and both are read in `retail/api/agent_config.py`. Setting `MERCHANT_ANALYSIS_CODE_EXECUTION` to `1` mounts the hosted code execution tool in the delegate. Its default is `0`, so the tool is absent until he asks for it:

```bash
MERCHANT_ANALYSIS_CODE_EXECUTION=1 python scripts/run_demo.py retail
```

The second variable, `MERCHANT_ANALYSIS_MODEL`, names the delegate's model. Left unset, the delegate uses the main model. He sets either one before launching, because the API reads its variables at startup.